Five types of action sort the follow-up steps in an internal investigation memo. Discipline comes first, and the memo must explain its basis in addition to naming the outcome. After it come changes to policy or process, training, further investigation of unresolved threads, and monitoring. This grouping is how the Recommendations section is arranged in the internal-investigation skill's memo template, which is part of the employment-legal plugin in Anthropic's claude-for-legal GitHub repository.